**Q: Am I right that UST's CEO framed the Claude work around industry-specific platforms? What did the CEO actually say?**

That's right. Krishna Sudheendra, Chief Executive Officer of UST, is quoted in the UST case study on claude.com: "Combining Claude with UST's engineering and industry expertise lets us bring industry-specific platforms to market that help clients operationalize AI-led decisions safely and securely." The industry systems with Claude embedded that the case study describes are UST CarePath in healthcare, UST IntelliOps in telecom, and UST FinX in banking. In each of those industries, UST pairs Claude with human approval steps and audit controls.